Claude can authenticate to a connector's authorization server with a signed client assertion when the server's metadata lists `private_key_jwt`. How widely this applies depends on the sign-in. For Enterprise Managed Auth exchanges (auto-connect for an organization's users), it is possible even if `token_endpoint_auth_methods_supported` doesn't include `"none"`. For other sign-ins it is limited to some servers, so `private_key_jwt` alone is no guarantee. To do it, Claude presents a second Client ID Metadata Document, recognizable by a URL that ends in `/confidential_client`.